Starting from a form is the Sign in with Claude approach for one specific case: the user already has a logged-in session in your product and is adding Claude as a way to log in. A link is the wrong starting point in that situation. The case affects Step 1, where your back end sends the browser to the authorization endpoint. Sign in with Claude is a Claude Platform beta.